**We run Claude Models on Google Cloud (Anthropic managed) with self-hosted Managed Agents environments. A colleague elsewhere says self-hosted sessions take memory stores. Does that cover us?**

Your colleague is right in general, but your platform is one of two exceptions. Memory stores, the public-beta feature that keeps small text files across sessions, are not available on self-hosted environments on Claude Models on Google Cloud (Anthropic managed) or on Claude Platform on AWS.

Outside those two platforms, a self-hosted environment attaches a store exactly as a cloud environment does: add a `memory_store` entry to `resources[]` when you create the session. `memory_store` is also the only resource type that self-hosted environments accept, so `file` and `github_repository` resources can't be attached there.